Late on a Friday, a contractor building an events dashboard notices something odd. The same Zoom credential is accepted on one call and refused on the next, though nothing changed except the address being called. He asks what to suspect first.

The Token + Scope Playbook in the partner-built Zoom plugin, part of Anthropic's knowledge-work-plugins repository, names the wrong OAuth app type as the number one cause of a "token works for endpoint A but not endpoint B" problem.

The contractor should therefore find out which of the two types issued his token. Server-to-Server OAuth is meant for backend automation and shows no user consent screen. User OAuth (authorization_code / PKCE) is meant for per-user actions and involves user consent. The playbook makes this identification Step 1 of five, ahead of checking scopes or expiry.